**Q: Is Code Mode in Claude Code stable? I assumed it was on for everyone now, and I'd like to tell Anthropic what I think of it.**

It is neither stable nor on for everyone. Code Mode, the Claude Code feature in which Claude writes JavaScript that makes several tool calls in one step, is experimental and off by default, so a session uses it only after you turn it on. Any release may change it or remove it, which matters if you plan to build a team routine around it. To send your feedback, run this command in Claude Code:

```text
/feedback
```